**One lesson or two for new staff?**

A trainer at an engineering firm is preparing an onboarding session. The developers there already know the outputs they get from Claude Code, and the project managers are starting on Claude Cowork. He needs to decide whether to teach two kinds of output or one.

One lesson covers both groups. Anthropic's claude.com changelog says that Claude Cowork "now makes the same artifacts you get elsewhere in Claude, the kind that launched first in Claude Code." These are called standard artifacts, as distinct from the live artifacts Cowork made earlier. Claude Code had this kind first, so the developers' experience carries over to what the project managers make in Cowork. The trainer should add a single caveat: an organization with customer-managed encryption keys, zero data retention, or a HIPAA-ready configuration keeps using live artifacts.